At a contract expression lab, a technician discovers that a client's designed protein gives no usable absorbance reading at 280 nm, because the sequence contains neither tryptophan nor tyrosine. She asks why nobody noticed while the sequence could still be changed freely.

Anthropic's Binder Gauntlet guide places this check inside the design loop for that reason. Its back-tests page groups it with two others: labile Asn/Asp motifs in the binding interface, and alanine-heavy stretches that read as hydrophobic on sequence scales. All three recur in helical de novo panels, and they "cost a redesign when found at the end and nothing when found at round one". The guide therefore tells Claude to run the cheap checks of the `binder-gauntlet` skill at every selection round.